**Q: I'm new to all this. If I hook up my bookkeeping software during setup of Anthropic's Small Business plugin, will I still have to type in my country and currency?**

Not if your bookkeeping software exposes them. The plugin's smb-onboard skill tells Claude that once the first accounting ledger connector is live, it should read the organisation record before the prove-value recipe (the first real run) starts. From that record Claude fills the three locale fields of your profile, which are country, currency and financial year end, without asking you. The instruction is to "Take what the connector exposes." Questions come up only for gaps. With NetSuite, for example, Claude asks for the year end if the connector does not expose it.